**Our team wants shorter replies from Claude in Claude Code. Can we distribute that through our plugin?**

Yes, as an output style, which changes how Claude formats and phrases its replies. A Claude Code plugin stores each style as `output-styles/<name>.md`, with frontmatter on top and the instructions below it. For example, `output-styles/terse.md`:

```markdown
---
name: terse
description: Answer in as few words as possible
keep-coding-instructions: true
---

Keep every reply short. Skip preambles and summaries.
```

The style is listed under the plugin's prefix, so if your plugin is called `my-plugin`, teammates find it in `/output-style` as `my-plugin:terse`. Each further style gets a Markdown file of its own in the same folder.